**Same code, different credentials, different outcome**

One program with no project configured may find a project ID in one environment and none in another. On Claude Models on Google Cloud (Anthropic managed), a beta SDK client given no constructor value checks `ANTHROPIC_GOOGLE_CLOUD_PROJECT`, then `GOOGLE_CLOUD_PROJECT`. With both unset, the result depends on the kind of Google credential in use, since only some types carry a project. Where one is carried, the client uses the project reported by Application Default Credentials.